Forty people work on Tunde's customer support team, and picking each one by name to pass along his reply-formatting workflow is tedious. He would rather send it to the whole team at once. In Claude Enterprise, the setting for this is Share with groups. It lets members share a skill (a folder of instructions, scripts, and resources that Claude loads for a task) or a plugin (skills bundled with components such as connectors and sub-agents) with an entire group. Two conditions apply. First, Share with groups is off by default, so the organization has to turn it on. Second, the receiving group must have "Share resources with this group" turned on. Until both are in place, Tunde cannot share his workflow with the support group as a whole.